Loading a long session from S3 gets slower as part files accumulate, because the Claude Agent SDK for Python's S3 reference store creates one new JSONL object per `append()` and rebuilds the transcript in `load()` by listing, sorting and concatenating those objects. Beyond 1000 parts, pagination still returns correct results while latency rises linearly; periodic compaction is the suggested remedy. The objects follow this layout:

```
s3://{bucket}/{prefix}{project_key}/{session_id}/part-{epochMs13}-{rand6}.jsonl
```

The unpackaged reference adapter with this design is `s3_session_store.py`.